`sshHostSandboxUnavailable` is a Claude Desktop configuration key that decides what happens to a Code session over SSH when the sandbox from the organization's policy can't start on the remote host. Set to `refuse`, it stops such sessions. Left unset or set to `warn`, it lets them run with a warning, and shell commands can then run outside the sandbox. A few cases still let sessions run under `refuse`, for example a configuration that asks for no sandbox at all.